Sofia's prototype passes a plain string to `query()` in the TypeScript Agent SDK, and now her product manager wants a follow-up question in the same conversation.

With `query()`, the V1 API, adding multi-turn logic requires restructuring around an input generator: an `async function*` that yields user messages and whose result is passed as `prompt`. Her code must coordinate when to yield the next message.

```typescript
import { query } from "@anthropic-ai/claude-agent-sdk";

async function* createInputStream() {
  yield {
    type: "user",
    session_id: "",
    message: { role: "user", content: [{ type: "text", text: "What is 5 + 3?" }] },
    parent_tool_use_id: null
  };
  yield {
    type: "user",
    session_id: "",
    message: { role: "user", content: [{ type: "text", text: "Multiply by 2" }] },
    parent_tool_use_id: null
  };
}

const q = query({
  prompt: createInputStream(),
  options: { model: "claude-opus-4-7" }
});
```

Sofia then reads the replies with `for await (const msg of q)`. The generator-free V2 session API is unavailable on Agent SDK 0.3.142, which removed it.